The append-only reminder pattern for Claude API tool loops uses `clear_at: "next_user_message"` (beta `mid-conversation-system-clear-at-2026-08-21`). After every user message holding `tool_result` blocks, the application adds a new `role: "system"` message with that field. Earlier copies are never deleted, so the cached prefix keeps matching.

```json
{"role": "user", "content": [{"type": "tool_result", ...}]},
{"role": "system", "content": "Stay within the task scope.", "clear_at": "next_user_message"},
{"role": "assistant", "content": [{"type": "tool_use", ...}]},
{"role": "user", "content": [{"type": "tool_result", ...}]},
{"role": "system", "content": "Stay within the task scope.", "clear_at": "next_user_message"}
```

Claude Sonnet 5.5 is the exception, because it can ignore reminders sent after every tool result.